Testing is the state in which a new linked billing OAuth app begins in the Claude Console. Linked billing is Anthropic's beta feature that bills a platform's customers directly. While the app is in testing, only the test users that the platform lists, up to 10, can link it, and each must set a monthly limit of $50 or less. Before the app is live, the platform verifies the app's domain and Anthropic reviews the app, unless the platform's organization has invoiced billing.